**Q: I can already put together a simple MCP server. Does Claude Academy have anything that goes further?**

Yes, look at "Model Context Protocol: Advanced topics." This Claude Academy course picks up after the basics of the Model Context Protocol (MCP) and concentrates on three features. Sampling is how a server requests language model calls through its connected client. Notifications are a type of message that the MCP specification treats separately from request-result pairs, and they include progress notifications. Roots grant a server access to specific directories. Each of these protocol flows comes with an interactive walkthrough, so the course shows how the exchange between client and server unfolds.